**So I added a prompt hook on `TeammateIdle` in Claude Code hoping it would nudge teammates who quit early. The check fails, yet the teammate still goes idle. What am I missing?**

You need `continueOnBlock: true`. When a prompt hook (`type: "prompt"`) on `TeammateIdle` returns `ok: false`, the default is that the teammate goes idle and the reason appears in its transcript. Enabling the flag sends the reason to the teammate and keeps it working:

```json
{
  "type": "prompt",
  "prompt": "All unit tests pass",
  "continueOnBlock": true
}
```

The same rule covers `TaskCompleted` when it fires at the end of a teammate's turn. `TaskCompleted` on a `TaskUpdate` call is different: Claude gets the reason as the tool result and the turn continues regardless of `continueOnBlock`.